**The 28,000-level nesting limit in mods**

The 28,000-level nesting limit applies to Claude Code mods on v2.1.299 or later, in three places. For a mods API call's arguments, the call rejects past the limit. For a changed event passed to `next`, outside `ui.render` and async generator hooks such as one on `turn.step`, `next` rejects. For a hook's return value, outside `ui.render`, `ui.resolve`, and async generator hooks, the result is refused. The message in each case carries `nesting deeper than 28000 levels is not supported`.